**My report reads `title` and `description` from artifact publish events, and I'm not getting values. Is this a bug?**

No, it's intended. On the `claude_artifact_published` activity in the Compliance API feed (`GET /v1/compliance/activities`), neither field is populated any longer. The `description` field corresponded to the gallery-card description supplied at publish time, which is now intentionally left out of the feed. The `title` field is marked deprecated. You can often still recover the title with a lookup based on the activity's `claude_artifact_version_id`: use List Code Artifacts when `claude_published_artifact_id` starts with `cart_`, and Get artifact metadata for other artifacts. Neither lookup works after the artifact has been deleted.